Before his team adopts a new add-on for Claude, a developer responsible for shared tooling wants to know at which moments it will run. He asks this about everything that runs automatically in his teammates' sessions.

For the Scapegoat plugin, the Claude marketplace listing answers with four hooks. A hook runs at a particular moment in Claude's work, and the listing states the moment for each one:

- `PreToolUse` runs before a tool call.
- `SessionStart` runs when a session starts.
- `Stop` runs when Claude finishes responding.
- `SubagentStart` runs when a subagent starts.

He can therefore tell his team that Scapegoat runs at the start of a session, at the start of a subagent, ahead of tool calls and at the end of Claude's responses. The same listing describes Scapegoat as "Consistent code for Claude" and names its two components, `scapegoat` and `test-audit`.